A workspace's spans go to every enabled telemetry destination that covers it, so coverage determines where spans are sent. The Anthropic Terraform provider describes coverage through three nested read-only attributes named `all`, `exclude` and `include`, none of which has fields listed in the schema. They belong to the `workspaces` attribute of the `anthropic_telemetry_destination` data source.